Thinking and the visible response draw on one shared output allowance, and that allowance is a hard cap. A small value therefore fits badly with high effort, the setting that makes Claude spend more tokens. Be generous on Claude Opus 5.5 when effort is `xhigh` or `max`, on Claude Fable 5 when it is `high` or `xhigh`, and on Claude Fable 5.1 from `high` upward. The cap is set with `max_tokens` in the Claude API, which appears as `MaxTokens` in C# and Go and as `maxTokens` in Java and PHP.